# Comparing the four modes of `/law-student:study-plan`

The study-plan skill belongs to the law-student plugin in Anthropic's claude-for-legal repository on GitHub. It keeps a bar or exam study plan in `study-plan.yaml`, and a flag chooses which of four modes it runs in. The file's `session_history` list, mentioned below, is the log of completed study sessions.

| Flag | Purpose |
|---|---|
| `--build` | Creates a fresh plan; this is the default |
| `--update` | Re-reads `session_history`, adjusts weightings and fills in the upcoming daily schedule |
| `--status` | Shows what is on deck today or this week, the score trend and what is slipping |
| `--cram` | Forces cram mode, even with the exam more than 4 weeks away |

**`--update` and `--status`.** Both concern a plan that is already under way. The update mode revises the plan, changing how subjects are weighted and scheduling the days ahead. The status mode is a report on upcoming work and on progress so far.

**`--build` and `--cram`.** When building a schedule, the skill applies normal mode at four or more weeks from the exam and cram mode at less than four weeks. Cram mode favors high-yield topics over full coverage. The `--cram` flag is a user override of that threshold, so a student who is further out can still choose it.

**Limits that apply.** The skill says that it does not predict the exam. Cram mode relies on how often subjects have appeared historically, and a high-yield subject is not guaranteed to be tested. It also states that it does not guarantee a pass, because the plan is a scaffold and the work falls to the student.